**Our migration job can't be thrown away because the Claude API is overloaded for five minutes. How do we keep it alive in an async tool loop?**

Add your own resend step. With async tools on the Claude Messages API, your application runs the slow work and reports the result later. In the sample Python loop, the Anthropic SDK's 10 retries usually last under a minute, and if they all fail, the `finally` block stops the running work.

To outlast that, catch overload and connection errors. Then send the request again while calls are running, with a delay between attempts and a limit on them.

A retry loop around the SDK is normally advised against. This case is an exception, because the loop keeps the running work alive.